**Briefing: Claude Fable 5.2 and Claude Mythos 5.2**

Anthropic introduced two models in a single claude.com changelog entry titled "Claude Fable 5.2 and Claude Mythos 5.2." The entry presents Fable 5.2 as a model "for your hardest, longest-running technical work."

*Intended work.* In Anthropic's description, Claude Fable 5.2 takes on the most ambitious, open-ended technical work. The example the company gives is a software migration that runs for hours.

*Speed.* Anthropic says Fable 5.2 generates output up to 30% faster than its predecessor, Claude Fable 5.1. The figure is stated as an upper bound ("up to"), and it refers to the generation of output.

*The second name.* Claude Mythos 5.2 is the same model as Fable 5.2. What sets it apart is who it is for: cyber and life sciences organizations that belong to Anthropic's Cyber and Life Sciences Verification Programs.

*An effect on another Anthropic product.* With this release, Claude Security began scanning with Claude Mythos 5.2. Anthropic's wording in the entry is that Claude Security "now scans with it."

In summary, the entry covers one model under two names. Fable 5.2 is aimed at long, open-ended technical tasks, and Mythos 5.2 serves organizations in the verification programs and is the model that Claude Security uses for its scans.